SAP HANA CLI is a plugin listed in the Claude marketplace at claude.com/marketplace/plugins/sap-hana-cli. It integrates 150+ SAP HANA database tools directly into Claude Code, and it does so through the Model Context Protocol (MCP). The plugin works with databases in SAP HANA Cloud and with on-premise SAP HANA databases. Its listing summarizes the tools as covering query, import/export, profiling, comparison, backup and monitoring.